**Knowing where a streamed Claude response begins and ends**

A client that reads Claude's output over raw HTTP streaming needs markers for the opening and the finish of the message. In the Claude API, as described in the July 2, 2024 Claude Cookbook guide on retrieval augmented generation (recorded with older Claude 3 models), the first marker was `message_start` and the last was `message_stop`. Between them, every content block was sent through its own start, delta and stop events, and `message_delta` events came after the blocks. The one event type outside this ordering was the ping, which could occur anywhere in the stream.